**Get Session Thread (Managed Agents API, Amazon Bedrock, beta)**

Get Session Thread is the endpoint that retrieves a single session thread in the beta Managed Agents API for Amazon Bedrock. The method is `GET`, and the path carries two parameters: `session_id` for the session and `thread_id` for the thread within it.

```
GET /anthropic/v1/sessions/{session_id}/threads/{thread_id}
```

Nothing follows `{thread_id}` in this path. The related endpoints for archiving the thread, listing its events and streaming its events append `/archive`, `/events` and `/stream` to it.